**Fullscreen rendering mode in the Claude Code CLI**

Fullscreen rendering mode is a Claude Code display mode to switch to when the display flickers or the scroll position jumps while Claude is working. It changes how scrolling happens: you move through the conversation inside Claude Code itself, with the mouse or the PageUp key, and you no longer use the terminal's native scrollback for that. The command `/tui fullscreen` switches to it. In screen reader mode this advice does not apply, because Claude Code renders as plain scrolling text there, except in attached background sessions.